A transformation lead keeps getting the same message from colleagues: "Do I need approval for this AI idea, and from whom?" She wants rules that people can apply to themselves without slowing everyone to a crawl.

Jamf built its AI governance model for that purpose, according to Anthropic's case study of its Claude Enterprise rollout. The model is called "One Framework, Three Roads" and was developed by Nick Benyo, Principal Solutions Architect on Jamf's Enterprise AI and Automation team. It applies one consistent set of principles around data security, acceptable use and documentation. It then provides three distinct paths based on use case complexity: the Express lane, the Toll Road and the Off-Road path. The design is self-sorting, which means employees can see their own path and nobody has to ask which process applies.